Before any sign-in code can send users to Claude, it needs an app registration to work with. The developer therefore starts in the Claude Console by picking a client type, creating the app, and configuring how a confidential client authenticates. Code comes next, followed by testing, and publishing comes last. The registration at the center of this sequence is the OAuth app for signing in with Claude, a feature that is in beta.